A call can complete and be billed even though the eval attempt around it fails, for example when the grader crashes afterward. Leaving that call out would understate what a Claude app eval cost. For accurate totals, the runner records the attempt's `model` and `usage` on its row in the errors sidecar, `errors.jsonl`, and adds that usage to the spend figures.